**The Rate chats setting (Claude Team and Enterprise plans)**

Rate chats is an organization setting on Claude Team and Enterprise plans, found under Organization settings > Data and Privacy. A Primary Owner or Owner can use it to disable the ability of organization members to submit feedback to Anthropic through the thumbs up/down button. That button matters for data handling because feedback sent with it leads Anthropic to store the entire related conversation for up to 5 years, and the feedback may be used to train models.